**Q: Which features in JetBrains' tools run on Claude, and is there an example of a hard job it handled?**

Anthropic's customer case study lists three areas where JetBrains integrated Claude into its suite of development tools. Documentation generation covers writing documentation for code. User-driven refactoring covers improvements that a developer requests. The third area is agentic workflows, where the case study said Claude excelled in complex scenarios. Its example was applying GraalVM to a Gradle project, which it called a notoriously complex task. JetBrains accesses Claude through Amazon Bedrock, and the case study does not specify which Claude version handled the GraalVM scenario.